**Q: I'm new to this and want to set up the claude-quickstarts self-hosted Docker demo by hand. What do I do before the first run?**

There is a one-time setup, run from `managed-agents/self-hosted-sandboxes/docker`:

```sh
ant apply .
cp .env.example .env
```

The first command uses the `ant` CLI to create the self-hosted environment and the agent, and it records their IDs in `claude-lock.json`. The second gives you a `.env` file to fill in. Next, mint a key for the new environment in the Console: open Environments, choose that environment, then go to Keys. Put the key in `.env` as the value of `ANTHROPIC_ENVIRONMENT_KEY=`. This environment key is the credential that the host's poller uses to claim managed-agent sessions from the environment.